# Default Claude Code managed settings in `rbac_groups` mode

Claude Enterprise organizations can read their Claude Code managed settings through the Claude Code Managed Settings API, a part of the Claude API that is in beta and is not offered to other kinds of organization. One of its endpoints, Get RBAC Group Default Claude Code Managed Settings, retrieves the organization's default settings:

```
GET /v1/organizations/claude_code/managed_settings/rbac_group_default
```

The word "default" has a specific meaning here. In `rbac_groups` mode, some members may not belong to any RBAC Group that appears in `rbac_group_order`. The default Claude Code managed settings are what those members receive. An administrator who wants to know which settings apply to a person outside every listed group reads this endpoint.

A successful call returns a `BetaClaudeCodeRBACGroupDefaultManagedSettings` object with three fields:

- `type` identifies the object and always has the value `claude_code_rbac_group_default_managed_settings`.
- `settings` is a map that holds the default settings document itself.
- `updated_at` records when the default settings last changed.

A sample 200 response shows the shape, with placeholder content inside `settings`:

```json
{
  "settings": {
    "foo": "bar"
  },
  "type": "claude_code_rbac_group_default_managed_settings",
  "updated_at": "2019-12-27T18:11:19.117Z"
}
```

The `settings` field is not always a map. It comes back as `null` in two situations: when the organization has set no defaults, and when the stored document can no longer be read. In the second situation, the value remains `null` until someone replaces the document.